# How to reconnect an MCP server after sleep or a clock change

From v2.1.307, Claude Code prints this message when a connection to an MCP server times out and the system clock moved forward during the attempt:

```text
MCP server "<name>" connection timed out. Your computer went to sleep or its clock changed while connecting.
```

Both causes are named because Claude Code has no way to distinguish a sleeping computer from a clock that was set ahead. Earlier versions reported a timeout message such as `MCP server "<name>" connection timed out after <N>ms` in its place.

The remedy is another connection attempt, with the computer kept awake until it finishes. Pick the step that matches where you saw the message.

1. **Interactive session.** Run `/mcp`, choose the server from the list, and select **Reconnect**.
2. **Shell.** Repeat whichever command you ran: `claude -p`, `claude mcp list`, or `claude mcp get`. Should the server now fail with a message that opens `Skipping connection (recent failure cached`, let 15 minutes pass and then run the command once more.
3. **Agent SDK application in TypeScript.** Call `reconnectMcpServer()`.
4. **Agent SDK application in Python.** Call `ClaudeSDKClient.reconnect_mcp_server()`.

A successful connection ends the matter, since there is nothing to repair.

A second failure splits two ways. When the new message is different, troubleshoot it as an MCP server that doesn't connect. When the same sleep-or-clock message returns although the computer stayed awake and its clock was untouched, report it as an error.